An agent in a Managed Agents session calls the model and uses tools that the API executes. Your application sent none of those model requests and ran none of those tools, so the Anthropic SDK's client-side spans are not where they are recorded. Both the agent's model requests and the API-run tools are covered by OpenTelemetry API tracing. SDK tracing remains the place to look for your own requests and, in the Python, TypeScript, and Go SDKs, for tools run by the session tool runner or by a self-hosted sandbox's environment worker.